**Governed skills at a regulated firm: the Man Group case**

Tushara Fernando's Code with Claude London session, "Building signals that trade themselves," explains how Claude Code was taught the working methods of Man Group, a regulated investment firm. The methods in question belong to the firm's quants, the quantitative specialists who research trading signals (indicators used to decide when to buy or sell). The session credits two things with passing on to Claude Code the way these quants have worked for decades: a core data layer and a governed skills framework. In Fernando's telling, this pairing is what made AI-researched trading signals possible inside a firm subject to regulation.

The arrangement had spread widely by the time the session was described. According to that description, it covered more than 100 skills and reached about 750 people, a number that counts developers and quants together.

Governance appears twice in the description of the session. It first qualifies the framework itself, which is called "a governed skills framework." It then returns as the session's promised takeaway, in these words: "Walk away with the governance model that lets compliance say yes to AI on your most load-bearing workflows." The promise is addressed to the audience and concerns their own firms. It offers a model under which a compliance function can approve AI on the workflows that a business depends on most.